`start_url` is the host's link among the values that the Zoom REST API typically returns when a meeting is created. The REST API skill in the Zoom plugin for Claude (partner-built, in Anthropic's knowledge-work-plugins repository) notes two properties of it: the link is often time-limited, and it is tied to the host context. Participants have a different value, `join_url`, for joining through Zoom clients or web join links.